**Q: One held-out case hasn't moved in four rounds of hill-climbing our Claude app's eval. It's right there in the score history. Can I point the next change at it?**

No. Hill-climbing (run the eval, change the app, rerun) uses a held-out test split to show whether changes generalize, and that only works while test results have no say in what gets changed. Aiming a round at a flat test row leaks the held-out signal, even if nobody opens its transcript.

`trajectory/scores.tsv` records how each case has moved across rounds. Filter it to train rows, the IDs in `_state.json.train_ids`, before picking focus cases. The analyzer subagent that proposes the change is also told not to reference test cases. Look for train cases that are stuck flat and work from those.